**Can I move a large workload over all at once?**

*We're shifting a heavy job onto Claude Models on Google Cloud (Anthropic managed). Our organization has barely used the target model so far, but the peak fits within our rate limits. Is there any other constraint?*

Yes, ramp limits. They apply to Claude Models on Google Cloud (Anthropic managed) in addition to rate limits, and they cap how fast your Anthropic organization's token usage on a model can grow.

Fitting under the rate limit therefore doesn't settle the question. A jump from almost no usage of a model to full production volume is rapid growth on that model, which is what ramp limits restrict. Plan the move so that token usage on the model rises in stages.